**Showable or rotate-only: picking steps without MCP tunnels access**

Can the token's value be shown, or can it only be rotated? That question settles the compromise steps for a Claude Enterprise organization without access to MCP tunnels. A value that can be shown means using the instructions written for the banner "This is a beta tunnel." Rotation as the sole option means using the instructions written for a **Beta token**. Such an organization sees neither that banner nor a Beta token on the tunnel's page, which lists a **Tunnel token** instead.